Claude Tag read-only mode refuses manual changes to three settings with a narrow exception for each. Changes to `instructions` or `model` are refused unless a person makes them in Slack on a group direct message. Changes to the environment, `environment_id`, are refused except when they start or stop the use of a self-hosted runner pool. These rules hold while the mode is on. The Claude Tag API is in beta for Claude Enterprise organizations only.